**Q: We have a lot of departments, and I'm guessing each would need its own custom-built agent setup. Does Anthropic's guidance assume that too?**

It does not. Anthropic's guide "Building AI agents for the enterprise," introduced on April 30, 2026, covers how to bring agentic AI capabilities to every team in an organization using Claude Cowork, an Anthropic product, without requiring a custom build for each team. For planning the rollout, the guide also includes a deployment framework for Claude Cowork that spans six months. Customer stories from L'Oreal, Lyft, and Rakuten are part of the same guide.